**Glossary: Four Defined Terms in the claude-code-playground CLA v2.2**

The Individual Contributor License Agreement (CLA) v2.2 for Anthropic, PBC's claude-code-playground project defines its main vocabulary in section 1. "The Company" below means Anthropic, PBC.

**You (or Your).** This word refers to the party making the agreement with the Company, which is either the copyright owner or a legal entity that the copyright owner has authorized. When the party is a legal entity, it is grouped with every other entity that controls it, is controlled by it, or is under common control with it, and the group is considered a single Contributor.

**Control.** The term decides which entities are grouped, and it has three alternative meanings. The first is the power, direct or indirect, to cause an entity's direction or management, whether by contract or otherwise. The second is ownership of fifty percent (50%) or more of the outstanding shares. The third is beneficial ownership of the entity.

**Contribution.** Any original work of authorship can qualify, including modifications or additions to an existing work. It must be intentionally submitted to the Company for inclusion in, or documentation of, any of the products that the Company owns or manages, which the agreement calls the "Work."

**Submitted.** Electronic, verbal, and written communication sent to the Company or its representatives all count. Examples named in the agreement, which are not an exhaustive list, are electronic mailing lists, source code control systems, and issue tracking systems managed by or on behalf of the Company for discussing and improving the Work. One exclusion applies: communication that the contributor conspicuously marks, or otherwise designates in writing, as "Not a Contribution."